Supported models for Claude Managed Agents webhooks (beta) total twenty:

- Fable: `claude-fable-5-2`, `claude-fable-5-1`, `claude-fable-5`
- Mythos: `claude-mythos-5-2`, `claude-mythos-5-1`, `claude-mythos-5`, `claude-mythos-preview`
- Opus: `claude-opus-5-6`, `claude-opus-5-5`, `claude-opus-5`, `claude-opus-4-8`, `claude-opus-4-7`, `claude-opus-4-6`, `claude-opus-4-5-20251101`
- Sonnet: `claude-sonnet-5-6`, `claude-sonnet-5-5`, `claude-sonnet-5`, `claude-sonnet-4-6`
- Haiku: `claude-haiku-5-5`, `claude-haiku-4-5-20251001`

The feature notifies an application of major events without polling, and its beta header is `managed-agents-2026-04-01`.